**Risk detection is missing on our self-hosted Managed Agents install, and the startup log has `lacks privileges`. Which privileges, and for whom?**

The database role that the servers use needs privileges on the new risk detection tables. A startup line with `could not be checked` calls for the same fix.

On Kubernetes, put the role's name in `migrate.grantTo` in your values file, then apply the change.

If you run `cma-server migrate` yourself, two roles matter:

1. Set `CMA_STORE__MIGRATE_GRANT_TO` to the servers' role, which receives the privileges.
2. Run `cma-server migrate` as the role that owns the tables.

After that, restart the servers.